**Why AIG Built Underwriting by AIG Assist**

AIG is a global insurance organization. It helps businesses and individuals in over 200 countries and jurisdictions protect their assets and manage risks, and Anthropic describes its work with Claude in a customer case study titled "Reinventing commercial underwriting."

Underwriting is the work of assessing a risk and deciding whether to insure it and at what price. Each request for coverage reaches the insurer as a submission. In 2023, AIG recognized that this process was being slowed by manual effort. Data arrived from insurance brokers, clients and third parties in many formats, and people had to take it in and review it by hand. The company did not have the resources to review every applicable submission, and it believed that the unreviewed ones were missed opportunities for growth. Its response was to set out to embed AI at the core of its underwriting business.

To do so, AIG collaborated with Anthropic on workflows for a highly regulated industry. The result was a tool named Underwriting by AIG Assist, which AIG began building with the Claude 2.0 model. The intent was to process and analyze data from every submission received in the lines of business where the tool is deployed.

The case study describes the change in terms of where an underwriter's review starts. Previously, underwriters spent weeks gathering data before they could start a risk summary. With Underwriting by AIG Assist, they can open each review with a curated risk summary and a full audit trail, both generated by Claude.